**Whose policy did Claude Code check for cloud sessions?**

The organization behind an API key and the organization behind your claude.ai login are not always the same. If a Claude Code session runs on a credential like `ANTHROPIC_API_KEY`, the cloud-session policy that blocked you can be the one set by the key's issuing organization. On v2.1.296 and later you can recognize this case by its wording: the denial names the credential and finishes with `Cloud sessions use your claude.ai login.`